Two of the fixes for `each tool_use must have a single result`, an async tools 400 in the Claude Messages API, apply when the older of two adjacent results isn't the call's first running result. Adjacent here means that no response from Claude lies between them. If the older result is a progress update, write one `tool_result` block that combines both outputs and takes its `status` from the newer result. If the older result is final, delete the newer one, because a call accepts nothing after its final result.